**A session that runs again without a model request, then pauses at its cap**

A budgeted Claude Managed Agents (beta) session may return to `running` after receiving a confirmation or tool result, issue no model request, and then become idle with `budget_reached`. The `running` status in this sequence therefore doesn't show that the model was called. This pattern can occur in sessions with async tools, where an idle event carrying `requires_action` is able to arrive before the budget stop reason does.